Priya runs marketing alone for a small ceramics studio. She posts on several networks and wants help with unpaid posts that is not tied to any one of them. While browsing the Claude marketplace on claude.com, she finds a plugin called Social Posts Skills - Automations.app.

The plugin bundles 15 Agent Skills, and its listing calls them platform-neutral, meaning they are not built around a single social network. All 15 are aimed at organic social media posts, the kind a studio publishes without paying for placement. That suits Priya, who needs one set of tools for every channel she uses. The listing page has an "Add to Claude" button, which opens in a new tab, and a "What's included" list that describes individual skills such as social-content-calendar and social-carousel-storyboard.